**Reference: four slash commands improved in Claude Code 2.1.359**

Slash commands are typed at the Claude Code prompt. Version 2.1.359, dated January 5, 2027, improved the four below.

| Command | What changed |
|---|---|
| `/resume` | Search began finding a conversation by its title's words in any order. |
| `/memory` | The Auto-memory switch began saying which projects it covers. |
| `/mcp` | It began saying when a connected server needs a sign-in before it lists its tools. |
| `/claude-api` | The skill's structured outputs guidance was improved. |

**`/resume`.** Word order no longer has to match the title. Someone who recalls only that a conversation's title contained "export" and "invoice" can type the two words either way round.

**`/memory`.** Besides stating its coverage, the Auto-memory switch got a second improvement: turning it off works in a project that has its own setting.

**`/mcp`.** This command concerns MCP (Model Context Protocol) servers, which provide tools to Claude Code. A server can be connected and still hold back its tool list until you sign in. The new message identifies that state.

**`/claude-api`.** This one is a skill. With the improved guidance, code written for Opus 5.6 and Sonnet 5.6 retries when the output doesn't match the schema it was supposed to follow.

To pick among them, match the need: `/resume` finds an earlier conversation, `/memory` controls auto-memory, `/mcp` explains a server with no listed tools, and `/claude-api` guides structured outputs code.